# Test Plan: Four Checks to Run Against Claude Opus 5.6

This plan suits an application that streams responses, returns structured outputs, and holds long conversations, and that currently runs on Claude Opus 5.5.

**Test 1: Long thinking while streaming.** Send a hard prompt with `display: "summarized"`. Claude Opus 5.6 returns each thinking summary after the reasoning ends, whereas Claude Opus 5.5 streams it during the reasoning. The rest of the response still streams. While the model thinks, the API sends an empty `thinking_delta` event about once a second. *Pass:* the client shows progress during the wait and resets its idle timeout on any event, including empty ones.

**Test 2: Schemas.** Submit every schema used for structured outputs or strict tool use. Claude Opus 5.6 answers most keywords outside JSON Schema, such as `nullable`, with a 400 error, even where Claude Opus 5.5 accepts them. Because real mismatches are rare, also feed the parser a simulated response with the stop reason `schema_enforcement_failed`; on Amazon Bedrock, simulate an error instead. *Pass:* no nonstandard keyword remains, and nothing is parsed or executed before the stop reason is checked.

**Test 3: Long conversations.** Compaction, a beta feature, has the model write summaries, and Claude Opus 5.6 writes longer ones than Claude Opus 5.5. A low `max_tokens` can leave a summary cut off or missing. Context editing, also in beta, can clear old tool results, and only Claude Opus 5.5 gets a warning first. *Pass:* summaries are complete, and the agent saves the results it needs before they are cleared.

**Test 4: Effort sweep.** The two models share five effort levels, yet a level yields a different amount of thinking on each. *Pass:* results are recorded for `medium`, the shared default, and for several other levels on real tasks.